A grant-writing service wants Claude to produce a full application in one go, so its engineer gives the call a very high output ceiling. The Claude SDK rejects the call, and the engineer begins splitting applications into small pieces to get around it.

The splitting isn't needed. A Claude SDK can refuse a request that could run longer than 10 minutes without streaming, and a large `max_tokens` value on a non-streaming call can fall under that check. Each SDK has its threshold for long requests.

The fix has two parts. Send the request as a stream, which delivers the response as a series of events. Then collect the final message with the SDK's helper. The service still ends up with one finished message to save, even though nobody watches the text arrive.